Linked billing (beta) in Niteshift lets a customer whose Claude Platform organization is billed directly by Anthropic pay Anthropic for Claude usage in Niteshift. There are two ways to pay: with an existing Anthropic commitment, or pay as you go. Some credits can't be used. Any subscription that Niteshift charges is billed separately.